**Five tags for classifying document feedback**

Clarity, completeness, performance, accessibility and ux are the five labels available for classifying a suggested change to a document. Each suggestion carries one of them in its `category` field, for example `category: "clarity"`, and the tags are assigned when suggestions are generated for a specific document. The set is defined by the document-critique template, which the playground plugin in Anthropic's claude-plugins-official GitHub repository provides for document-review playgrounds.